**Q: I assumed Anthropic uses a single service account to reach our Google Cloud bucket for Enterprise Frontier Safeguards. Which address do I allowlist?**

There are seven Anthropic accounts. If domain-restricted sharing is on in your Google Cloud organization, meaning IAM grants can go only to your organization's members, customer-owned storage for Enterprise Frontier Safeguards (EFS, in beta) needs all of them allowed:

```text
anthropic-efs-ingest@anthropic-storage-us.iam.gserviceaccount.com
anthropic-efs-read@anthropic-storage-us.iam.gserviceaccount.com
anthropic-efs-maintenance@anthropic-storage-us.iam.gserviceaccount.com
anthropic-efs-media-erasure@anthropic-storage-us.iam.gserviceaccount.com
anthropic-efs-verify@anthropic-storage-us.iam.gserviceaccount.com
anthropic-efs-transcripts@anthropic-storage-us.iam.gserviceaccount.com
anthropic-efs-review@anthropic-storage-us.iam.gserviceaccount.com
```

Each one shares the same `@anthropic-storage-us.iam.gserviceaccount.com` suffix. In the policy, put `serviceAccount:` in front of every address. Your own project's Cloud Storage service agent needs to be allowed as well, which makes eight accounts in total.